Halfway through building a coworking space's membership tool, a Java developer has a successful response from Claude and is about to write a JSON parser for it. The goal is simply to read which plan the prospect asked about.

No parser is needed. When a class is passed to `outputConfig()` for structured outputs (replies that follow a schema), the Claude Java SDK returns a `StructuredMessage<ContactInfo>` whose text blocks hold the typed object. The code streams the content blocks, keeps the text ones, takes the first, and calls `.text()`:

```java
static class ContactInfo {
    public String name;
    public String plan_interest;
    public boolean demo_requested;
}

// params built with .model(Model.CLAUDE_OPUS_5_6) and .outputConfig(ContactInfo.class)
StructuredMessage<ContactInfo> response = client.messages().create(params);
ContactInfo contact = response.content().stream()
    .flatMap(block -> block.text().stream())
    .findFirst().orElseThrow().text();
```

A simple class with public fields is enough, so `contact.plan_interest` is ready to use. The class should be top-level or a `static` nested class.